"Anyone with the link," the Claude artifact sharing option that opens an artifact to whoever has its link, isn't available for every artifact. Artifacts that connect to other websites can't use it. Neither can artifacts containing an uploaded file that is still being checked or that didn't pass the check. The option itself exists on Pro, Max, Ultra, Team, and Enterprise plans.